An empty string sent by Claude as a date format would be an improbable mistake, yet guarding against it illustrates a pattern for tool functions, the Python functions Claude calls in applications built with the Claude API: validate the input, then report the problem in a helpful message. In the example below, the message is "date_format cannot be empty", delivered as a `ValueError`. The line that triggers it is `if not date_format` at the top of `get_current_datetime`.

```python
def get_current_datetime(date_format="%Y-%m-%d %H:%M:%S"):
    if not date_format:
        raise ValueError("date_format cannot be empty")
    return datetime.now().strftime(date_format)
```